**Layout checklist for an MCP App that expands beyond inline in Claude**

Run through these points before shipping an MCP App, an interactive interface embedded in a Claude conversation.

**Width is whatever the container gives you.** The host sends layout hints through `hostContext`. Apps always fill the container's width, and there are no fixed breakpoints to target. Confirm that the design holds from 320px up to fullscreen, built with container queries and the `hostContext` CSS variables.

**The composer may still be there.** In full screen mode, Claude's composer can stay visible so that users keep talking to the app through Claude. Design the experience with the composer in mind instead of assuming an empty bottom edge.

**Nothing floats in full screen.** Check that details are disclosed through collapsible sidebars, tabs, or pagination. Floating panels aren't used in this mode.

**Every control sits inside the safe area.** On mobile, the navigation bar and chat input can obscure the app, and the chat screen has content margins to respect. Users cannot interact with anything rendered outside the safe area, so a button under the mobile navigation bar is lost to them.

**Desktop gets the same care.** Safe areas apply beyond mobile. On web and desktop, the composer can overlay the bottom of an inline app, so keep interactive controls away from every edge.